`ant`, the CLI used with Claude Managed Agents, covers the control plane. That term means agents (persisted, versioned configurations under `/v1/agents`) and environments (container provisioning templates under `/v1/environments`). These resources are relatively static, so they are kept as version-controlled files and synced with `ant apply`, either by hand or from CI. The CLI's counterpart is the SDK, which covers the data plane: sessions, the stateful interactions with an agent, which are dynamic and are driven by your application.